Customer reviews pour into a hotel chain's analytics job every night, and a Python script passes each one to Claude for a summary. The data engineer wants a small function that takes a string and reports how big it is in Claude's terms, so the job can sort reviews by size first.

The Anthropic Python SDK has a method for this, `client.messages.count_tokens`, available on an `Anthropic()` client. It takes a `model` and a `messages` list, and the response holds the number in `input_tokens`.

```python
from anthropic import Anthropic

client = Anthropic()

def review_size(text: str) -> int:
    resp = client.messages.count_tokens(
        model="claude-opus-5-6",
        messages=[{"role": "user", "content": text}],
    )
    return resp.input_tokens
```

The method calls the Claude API's `POST /v1/messages/count_tokens` endpoint. Since token counts are model-specific, `claude-opus-5-6` is right here only if the summaries are generated by that same model.